When an eval of Claude models uses one model to produce free-text answers and needs a model to grade them, the question arises whether the same model should do both. The general guidance is to grade with a different model from the one that wrote the output. It's one of two practices that help with reliability, alongside grading a sample yourself. The model filling this separate grading role is called the LLM judge.